On Lena's Mac, integration tests talk to a local database through a socket file. They pass in her own terminal but fail to connect when Claude Code runs them in isolation.

Claude Code's sandbox isolates Bash commands from the filesystem and network on macOS, Linux and WSL2, and it has two settings for Unix sockets. The narrower one is `sandbox.network.allowUnixSockets`, which lists the socket paths that sandboxed commands can use on macOS. Lena needs just one socket, so she adds the database's socket path there.

The broader one is `sandbox.network.allowAllUnixSockets`. It lets sandboxed commands connect to every Unix socket, not only to listed paths, so it opens far more than Lena's tests require.

Both keys can go in any settings file: `~/.claude/settings.json` for the user, `.claude/settings.json` for the project, `.claude/settings.local.json` for local settings, or managed settings.